**Are Transcripts just Claude's answers, or both sides of the conversation?**

I've been picturing a log of model output only. Our customer is about to host their own Enterprise Frontier Safeguards bucket, so I'd like to be sure.

Both sides appear. In Enterprise Frontier Safeguards (EFS), Transcripts are readable copies of prompts and responses. They show user messages, Claude's responses, and tool calls along with the results of those calls. Text that your platform inserts into a user message is part of that message and shows up too. If you prepend formatting instructions to a user's question, for example, the customer's team can read them. The customer's bucket gets a Transcript only when a request leads to a Safety Case.